**Lecture notes: two shapes of coding agent on Claude Opus 4.8**

*1. Definitions*

- An autonomous, asynchronous coding agent receives a single user turn and carries the work forward from there.
- An interactive, synchronous coding agent receives multiple user turns as the person responds along the way.

*2. Observed difference*

Claude Opus 4.8 can behave differently, and consume a different number of tokens, across these two shapes. The interactive shape tends to be the more token-hungry one. The primary cause is that the model does more reasoning after user turns.

*3. What the extra tokens buy*

That reasoning is not pure overhead. Over a long interactive session it can strengthen long-horizon coherence, help the model follow instructions, and improve its coding. The price is higher token usage.

*4. Getting performance and efficiency together*

For coding products on Claude Opus 4.8, three measures work toward both goals:

- Set the effort parameter, which trades capability against speed and cost, to `xhigh` or `high`.
- Build in autonomous features, an auto mode being one example.
- Cut the number of times a human has to interact.

*5. The condition attached to fewer interactions*

When users speak less often, the first human turn has to carry the task, the intent, and the relevant constraints, stated clearly and accurately. Claude Opus 4.8 is more autonomous than prior models, so this pattern helps maximize its performance. The opposite habit, an ambiguous request clarified bit by bit over several turns, tends to lower token efficiency and sometimes performance too.